Mei set her study assistant to challenge her as hard as possible in first year. Now, tired in her 3L spring, she asks to get summaries before any questions, forgetting the earlier setting.

The `/law-student:customize` skill in the law-student plugin, from Anthropic's claude-for-legal repository, tells Claude to watch for this. If a change would make the study profile internally inconsistent, Claude is to flag the tension. The skill's own example is Mei's case: a "summary-first" learning style combined with a "maximum pushback" Socratic setting. Claude points out that the two pull against each other.

A second guardrail limits the scope: "One change at a time. Don't re-ask the whole interview." Noticing the conflict does not send Mei back through the cold-start interview, the plugin's full first-run setup. The conversation stays on the change she came to make.